**Manual resuming with Resumable Messages, step by step**

Resumable Messages (Claude API, beta) can be driven by hand once a turn pauses and returns a resumption token:

1. Repeat the same request.
2. Add the complete blocks from the paused response in an assistant message.
3. Put the token in `resumption`.

Should the new response pause as well, add its new blocks and send the new token. The cycle ends when `stop_reason` is `end_turn`, which signals a finished turn. Incomplete blocks stay out of these requests.